**Memory stores on Claude Platform on AWS and Google Cloud**

Memory stores in Claude Managed Agents (beta) have a restriction on Claude Platform on AWS and Claude Models on Google Cloud (Anthropic managed): only sessions in a cloud environment, where Anthropic runs the sandbox, can use them. If you switch to a self-hosted sandbox on either platform, moving tool execution to your own infrastructure, your memory stores don't carry over.